**I've never worked with a lawyer on an agency response. Does the employment-legal plugin suggest what to ask?**

It does. When a non-lawyer has not had an external response reviewed, the internal-investigation skill in Anthropic's claude-for-legal employment-legal plugin provides a brief to take to an attorney, and the last item in that brief is what to ask. There are four suggested questions:

1. Is this the right theory for the response?
2. Are we preserving defenses?
3. Should an outside firm take this over?
4. What needs redaction or a privilege log?

They come with the rest of the brief, which sets out the allegation, forum, deadline, investigation findings and risks.